# Decision guide: shaping the output of an Agent Skill

Authors of Agent Skills, the instruction packages that Claude loads from `SKILL.md`, have two common patterns for controlling what the output looks like. The template pattern supplies a skeleton of the output format. The examples pattern supplies sample inputs paired with the outputs they should produce.

**Must the format be followed exactly?** Use a strict template. This suits requirements such as API responses or data formats. Open with firm wording, such as "ALWAYS use this exact template structure:", and then write out the whole structure. For a report, that could be a title, an Executive summary, Key findings and Recommendations.

**Is adaptation useful?** Use a flexible template. Introduce it as "a sensible default format, but use your best judgment based on the analysis." Fill it with placeholders that invite change, such as "[Adapt sections based on what you discover]", and finish by telling Claude to adjust sections as needed for the specific analysis type.

**Does quality depend on seeing what good output looks like?** Use examples. Input/output pairs work in a Skill just as they do in regular prompting. They show Claude the intended style and level of detail more clearly than a description can alone.

| Need | Pattern | Typical wording |
|---|---|---|
| Exact format | Strict template | "ALWAYS use this exact template structure:" |
| Adaptable format | Flexible template | "use your best judgment" |
| Style and detail level | Examples | "Generate commit messages following these examples:" |

The two templates are one pattern at different settings, and the author picks the level of strictness that the task needs.